**We prototype with cURL and ship with the Anthropic Python SDK. How does endpoint selection for Claude on Google Cloud map between the two?**

Claude Models on Google Cloud (Google managed) has three endpoint types: global, multi-region and regional. With the SDK, the region value given at client creation picks one:

```python
from anthropic import AnthropicVertex

client = AnthropicVertex(project_id="MY_PROJECT_ID", region="global")
```

With cURL, the endpoint type determines two parts of the URL, namely the host and the `locations` segment. The hosts line up with region values like this:

- `"global"` uses `aiplatform.googleapis.com`.
- `"us"` uses `aiplatform.us.rep.googleapis.com`, and `"eu"` uses `aiplatform.eu.rep.googleapis.com`.
- A single region, such as `"us-east5"`, uses `{region}-aiplatform.googleapis.com`.